**Q: On my Mac, a sandboxed command needs to reach one service on localhost port 5432. Can srt open just that port rather than all of them?**

Yes, with `network.allowLocalPorts`, a macOS-only setting in Anthropic Sandbox Runtime (srt). It lists the ports on `localhost` that sandboxed commands may connect to directly, so `[5432]` covers this case. The setting permits connecting only and grants no binding or accepting.

Check what is behind each port before listing it. Whatever listens there runs outside the sandbox, so a local proxy on such a port carries traffic past the allowlist.